**Team plan here. I set a Claude Tag spend limit, so there's budget, but Claude still won't answer in our Slack channels. Why?**

A spend limit doesn't add any money. It's a cap on how much of your organization's usage balance Claude Tag can draw each billing period, and setting it doesn't fund that balance. On a Team plan, fund the usage balance first; until you do, Claude won't respond in channels regardless of the limit you set.

Spend limits live at `claude.ai/admin-settings/usage/claude-tag`. That is a different page from the main Claude Tag settings at `claude.ai/admin-settings/claude-tag`, so go to the usage page when you want to change a limit.